Anthropic's Claude Opus 5.5 runs on its SWE-bench Pro coding subset took place September 19 to 20, 2026. The `low`, `medium` and `high` effort figures are each an average of two runs, while the `xhigh` figure rests on one. Every run used a 16,384-token cap per turn, the same limit applied in the August 2026 Claude Opus 5 runs. That cap cut off 2 attempts at `xhigh` and none at the other three settings.